**Format instructions for Claude Opus 5.5 audits**

Claude Opus 5.5 follows format instructions closely, which matters when it audits images against brand guidelines. Tell it how to group the findings, such as Logo, Color, Legal and Claims. Also tell it what to return per item: filename, issue, guideline value, asset value and confidence. The result in Claude Cowork is a structured list that you can act on rather than prose.